A team reviewing its service options before adopting Claude Fable 5.2 or Claude Mythos 5.2 will find one supported and one not. The supported one applies to Messages API requests and has per-model platform availability that should be looked up: it is fast mode. The unsupported one is unavailable for either model, so plans for these models can't rely on it: it is Priority Tier.